**My single research agent works. Which Claude Cookbook example shows several agents working together?**

Open `01_The_chief_of_staff_agent.ipynb`. It follows "The one-liner research agent" in the Claude Cookbook and takes you from single agents to multi-agent orchestration with the Claude Agent SDK. It teaches three things:

- Orchestrating specialized subagents, which work under one coordinating agent.
- Implementing governance through hooks and custom commands.
- Adapting output styles for different stakeholders, such as executives versus technical teams.

The autonomous research skills from the earlier notebook are the foundation for it, so having a working single agent is the right starting point for moving on to enterprise-grade multi-agent systems.